**Q: My school teaches science topics in an unusual order. If I don't say where a lesson falls in my unit, will Anthropic's planning skill guess?**

Its guidance says not to. In the `k12-lesson-plan-creation` skill, the 2–3 sentence "Unit storyline context" section places a science lesson in its unit only when the teacher has said where it sits. It then covers what students figured out last time and how today advances the explanation. Otherwise the lesson is written to stand alone and is connected by concept, naming the ideas it builds on and pairs with, as in "builds on what students know about living things; pairs naturally with cells whenever you teach them." The reasoning is that schools sequence topics their own way, so a placement guessed from the standards' canonical order is right only for schools that follow it.